An activity log or UI built on the Claude Agent SDK is meant to reflect the steps an agent chose, so the call that merely delivers schema-shaped JSON under structured outputs is best left out, in TypeScript or Python. Filtering takes two steps, since `tool_result` blocks have no tool name. The application notes the `id` of every call it hides, then drops each `tool_result` whose `tool_use_id` equals one of those ids. The calls to hide are the `tool_use` blocks named `StructuredOutput`.